The `inline-tools-2026-09-15` beta on the Claude API lets a `tool_addition` block in a `role: "system"` message redefine a tool under an existing name, for instance with a changed description or schema. The redefinition has a limit: the name cannot be reused for a different type of tool. A request that tries this returns a 400 error.